**The `sizes` property of an MCP `Icon`**

`sizes` is an optional string on the `Icon` interface in SEP-973, a Model Context Protocol (MCP) proposal created 2025-07-15. It names one or more sizes at which the icon can be used: "48x48" for one size, "48x48 96x96" for two, or "any" for scalable formats like SVG. When `sizes` is absent, the client should assume the icon can be used at any size.

```typescript
const icon: Icon = {
  src: "https://example.com/icon.png",
  sizes: "48x48 96x96",
};
```